**My understanding is that parallel subagents on the Claude API cost the same as sequential work, since they share one prompt cache. Right?**

That belief fails on both points. Requests sent together don't share a prompt cache, and each subagent reads its own context, so cost can rise. What you gain is time. If an agent reviews several unrelated code modules one after another, running subagents side by side shortens the wait, and each subagent can have its own model and effort setting suited to its subtask. The lever applies only when the subtasks are independent. Compare seconds, quality and cost per task for the sequential and parallel versions before keeping the change.